**The JetBrains IDE terminal and Claude Code scroll speed**

The JetBrains IDE terminal gets its own scroll handling from Claude Code in fullscreen rendering, a research-preview mode of the CLI. In this terminal Claude Code ignores `CLAUDE_CODE_SCROLL_SPEED`, the environment variable that multiplies the base scroll distance elsewhere. The reason is the event rate: JetBrains' terminal sends scroll events far more frequently than other emulators do, so a multiplier tuned for a different terminal would overshoot.